A translation-memory startup runs quick jobs on `claude-haiku-4-5-20251001` and harder ones on `claude-opus-4-8`. Some traffic goes through Claude Platform on AWS, and a pilot uses Managed Agents. The developer maintains separate prompt files of glossary rules for each path and wants one reusable mechanism.

Agent Skills, which package instructions and resources for Claude to load on demand, are available on every Claude model, including both of these. On the Claude API, Claude Platform on AWS and Claude Models on Google Cloud (Anthropic managed), their status is Available in both the Messages API and Managed Agents, for all models. For Messages API calls, the developer lists each Skill's `type` and `skill_id` in `container.skills` and includes the code execution tool. For the pilot agent, Skills go in the `skills` array or load from a GitHub repository mounted on the session.